Steering in Claude Tag (Claude inside a team's Slack channels) means replying in the thread of a running session to shape its work. Anyone in the channel can do it, including people who did not start the session, and there is no need to mention `@Claude` again. The session folds the new instruction into work already in progress. A colleague can add context, redirect the approach, or pick up the result later.